"Where did that login actually get saved?" asks a developer of a veterinary appointment-reminder service. He ran `ant auth login` on his Mac and wants to look at the stored settings, and his Windows teammate has the same question.

The `ant` CLI, Anthropic's command-line tool for the Claude API, writes each OAuth profile (a saved browser login) under the directory named by `$ANTHROPIC_CONFIG_DIR`. The default location depends on the operating system:

- Linux and macOS: `~/.config/anthropic/`
- Windows: `%APPDATA%\Anthropic`

Inside that directory, one profile is split across two files. Settings go in `configs/<profile>.json`, and tokens go in `credentials/<profile>.json`. One exception applies on Linux and macOS: when `XDG_CONFIG_HOME` is set, `ant` uses `$XDG_CONFIG_HOME/anthropic`. Either teammate can run `ant auth status` and read the `Config dir` line to see the folder in use.